**We keep saved SMS and email templates in GoHighLevel. How would I send one to a customer through the Claude plugin?**

The `use-message-templates` skill in Conversations & SMS for GoHighLevel, a MakeBox plugin, handles this in four steps. It finds a saved GoHighLevel SMS or email template, fills it with the details of one customer, shows the filled-in result and sends it after approval. Because the result is shown first, the finished text can be read before it goes out. The skill is also the one to use when someone asks which SMS templates or snippets they have. Each use fills the template for a single customer.